Up to 5% is the increase that one localization platform saw in translations that could be published with no post-editing once it added Claude to its models. Two conditions frame the number: it holds for selected language pairs, and the comparison point is the platform's baseline with other models. The result was reported for Lokalise, which integrated Claude 3.5 Sonnet, in its claude.com case study.